# Annotated Test Session: Validating a Zoom WebSockets Integration

The WebSockets preflight runbook in the Zoom plugin (a partner-built Claude plugin in the anthropics/knowledge-work-plugins repository) defines three quick probes and supplies three copy/paste commands.

The probes ask whether the access token request succeeds and returns JSON, whether the WebSocket connects and receives at least one subscribed event, and whether the reconnect path works after a forced disconnect.

**Command 1** validates the S2S (server-to-server) token request. It posts a form-encoded body to Zoom's token endpoint and authenticates with a Basic header built from the base64 encoding of `$ZOOM_CLIENT_ID:$ZOOM_CLIENT_SECRET`.

```bash
curl -X POST "https://zoom.us/oauth/token" \
  -H "Authorization: Basic $(printf '%s:%s' "$ZOOM_CLIENT_ID" "$ZOOM_CLIENT_SECRET" | base64)" \
  -H "Content-Type: application/x-www-form-urlencoded" \
  -d "grant_type=account_credentials&account_id=$ZOOM_ACCOUNT_ID"
```

**Command 2** is a basic probe of the Zoom API using the token. The authorization scheme changes here from Basic to Bearer.

```bash
curl -X GET "https://api.zoom.us/v2/users/me" \
  -H "Authorization: Bearer $ZOOM_ACCESS_TOKEN"
```

**Command 3** tails the application logs of the WebSocket service and is meant to run while reconnect tests are being forced. The name `your-websocket-service` is a placeholder.

```bash
pm2 logs your-websocket-service --lines 120
```

**Reading the results.** The runbook expects JSON back from both the token probe and the API probe. In the service logs it expects a connect -> receive -> reconnect sequence. The connect and receive steps correspond to the second probe, and the reconnect step corresponds to the third.